While travelling, a photographer upgraded to Claude Max on her iPhone, and now that the trip is over she wants to stop paying. Because she subscribed through Claude for iOS, her subscription and payment are handled directly on the iOS device, and that is where she cancels. The steps are the same for Pro, Max, and Ultra. She opens the side menu in Claude for iOS, taps the gear or her initials at the bottom, and taps "Billing." From there she selects "Manage subscription" and follows the cancellation prompts. She can do this at any time, but it needs to happen at least 24 hours before her next billing date if she wants to avoid being charged for another period.